The MCP Registry Moderation Policy separates poor servers from broken ones. In the official MCP Registry, the preview registry of Model Context Protocol (MCP) servers at `registry.modelcontextprotocol.io`, low-quality or buggy servers are not removed. Non-functioning servers, also described as completely broken, are removed. Low-quality and buggy servers stay because the maintainers generally favor an open registry and push moderation to subregistries.